Hannah's log storage is filling with long model replies from Cowork. Her organization's saved selection includes **Claude's responses**, and her plan is to trim it by pushing a narrower device policy to every laptop.

For sessions that run in the cloud, that plan isn't dependable. In Cowork monitoring (Team and Enterprise plans), a cloud session started from Claude Desktop follows the `otlpContentCapture` key only when the app sends the key's list as the session starts, and cloud sessions started on the web or in the mobile app follow only the **Content capture** checkboxes. When the saved selection includes a kind of content, the key alone shouldn't be relied on to hold it back from a cloud session.

Hannah should instead open **Organization settings > Data and privacy**, clear **Claude's responses** under **Content capture**, and save a selection that leaves it out.